**Tool search with embeddings: three ideas behind the pattern**

A Claude application normally sends the definition of every tool with each request. The Claude Cookbook recipe "Tool search with embeddings" (November 24, 2025) shows a client-side alternative in Python, built with the `anthropic` SDK and the model `claude-sonnet-5-5`. In this pattern the application offers Claude a tool named `tool_search`, and the application's own code answers each search.

The first idea is semantic tool discovery. Embeddings are used to match a natural language query to the tools relevant to it, so Claude can locate the right capability without having seen the whole tool library upfront.

Dynamic tool loading is the second. The application returns tool definitions inside a tool result, using Claude's tool search feature, and Claude can put a newly discovered tool to work immediately, in the middle of a conversation. The recipe's requests enable this with a beta header:

```python
extra_headers={"anthropic-beta": "advanced-tool-use-2025-11-20"}
```

Context optimization follows from the other two. The recipe describes the initial context shrinking from thousands of tokens (19+ tool definitions) to the single `tool_search` definition, a cut in context usage of 90%+.

A short question shows how the ideas are meant to combine. When a user asks "What's the weather like in Tokyo?", the intended sequence has three steps. Claude calls `tool_search` to look for weather tools, which is where semantic discovery does its work. The tool result comes back with the weather tool definitions, which is dynamic loading. Claude then uses one of the tools it discovered to answer the question.